**We already use the Claude Code GitHub Action. Did Code Review replace it?**

No. The Claude Code GitHub Action remains open source and available, as Anthropic stated when it introduced Code Review on March 9, 2026. The two differ in depth and price. Code Review, which sends a team of agents to examine each pull request, optimizes for depth, so it is the more thorough option. It is also more expensive than lighter-weight solutions such as the GitHub Action.